**Our lab set up a shared project using the new projects beta in Claude. Claude Science doesn't respond in it, and in my own project a database lookup failed too. What's going on?**

Those are two separate issues in the new version of projects (beta).

First, Claude Science doesn't work in shared projects there yet. Move to a project that's private to you, or open a new chat outside any project.

Second, a website or database lookup can fail in the new version of projects (beta), for example one that relies on an API key you saved. For that problem, the fix is to start a new chat outside the project and ask for the lookup again.